**What exactly is a "scope" in Zoom OAuth, and does the Zoom plugin for Claude explain it anywhere?**

It does. The Zoom plugin is a partner-built Claude plugin for planning, building and debugging Zoom integrations, and it lives in the anthropics/knowledge-work-plugins GitHub repository. Inside the plugin, the file `skills/general/references/scopes.md` is its OAuth scopes reference.

That file defines scopes as permissions requested during OAuth authorization. Together, the scopes an app requests determine what the app can access in Zoom. A name such as `meeting:read` is one example: it lets an app view meeting details. The reference also tells developers to request only the scopes they need.